A climbing-gym chain built a membership service with tool endpoints under `https://members.example.com/mcp`. It should check a signed token on each agent call, but no token arrives.

A self-hosted Claude Managed Agents server gives agent tokens to the receivers listed in `agent_identity.direct.audiences`, which has no default. A receiver is the service that gets the token. Each entry has two fields: `audience`, a URL, and `urls`, the URL prefixes of that receiver's MCP servers. Here `audience` could be `https://members.example.com`, with `https://members.example.com/mcp` in `urls`.

This setting has no environment variable, so write it in the settings file: `compose.config.yaml` for Docker Compose, or the Helm chart's `server.config` value on Kubernetes. Adding it turns agent identity on, so the server also needs `agent_identity.issuer` and exactly one of `key_file`, `key_secret` or `kms_key`. The MCP host must appear in `mcp.allowed_hostnames` too.